A pasted list can be qualified against a user's ideal customer profile (ICP), and the entries that fit can be saved to a segment, through the `prospect` skill in the Common Room plugin for Claude. A request such as "find companies like [X]" runs a lookalike search, and results can be refined over several rounds. Throughout, existing accounts (Organization) are kept distinct from net-new companies (ProspectorCompany).